`Argument list too long` is the error Linux gives at process spawn when a single argument exceeds roughly 128 KB, and a long string `system_prompt` in the Python Agent SDK can trigger it. The cause is that the string travels as a command-line argument to the Claude Code CLI subprocess, so the failure comes before the SDK makes an API request. The threshold is lower on Windows, where the entire command line is limited to roughly 32 KB. Save a large prompt to disk and load it with `SystemPromptFile`.

```python
from claude_agent_sdk import ClaudeAgentOptions

from_disk = {"type": "file", "path": "prompts/large_prompt.txt"}
options = ClaudeAgentOptions(system_prompt=from_disk)
```